**Case study: a review tool grows three requirements**

A small C# tool sent one question to the Claude API through the Anthropic C# SDK and printed the answer. Its maintainer then received three requests.

**"Log an id for the first call."** There were two candidates. She routed the call through `WithRawResponse`, which returns the HTTP response; that one object supplies headers through `TryGetHeaderValues`, the request id through `RequestID`, and the familiar `Message` through `Deserialize()`. The `Message` has an `ID` of its own, so she logged both.

```csharp
List<MessageParam> messages = [new UserMessageParam { Content = "Review process() in utils.py." }];

using var response = await client.WithRawResponse.Messages.Create(new MessageCreateParams
{
    Model = "claude-opus-5-6", MaxTokens = 1024, Messages = messages,
});
Message first = await response.Deserialize();
Console.WriteLine($"request {response.RequestID}, message {first.ID}");
```

**"Support a follow-up with a new instruction."** The list became the conversation. She appended the assistant reply, the next user message and a `SystemMessageParam` (a system instruction given mid-conversation), in that order, then passed the list as `Messages` once more.

```csharp
messages.Add(new AssistantMessageParam { Content = first.Content.Select(b => new ContentBlockParam(b.Json)).ToList() });
messages.Add(new UserMessageParam { Content = "Now review the calling code." });
messages.Add(new SystemMessageParam { Content = "From now on, include type annotations." });
```

**"Let a second team run it in their workspace."** The tool's `client` had been constructed with `ClientOptions.ExtraHeaders` containing `["anthropic-workspace-id"] = "wrkspc_..."`. She derived a copy for the second team and called `Messages.Create` on that copy for their requests.

```csharp
var otherWorkspace = client.WithOptions(options => options with
{
    ExtraHeaders = new Dictionary<string, string> { ["anthropic-workspace-id"] = "wrkspc_other" },
});
```